Hebbia's Matrix, an AI platform for financial professionals, could already pull out and synthesize a credit agreement's covenants with earlier Claude Sonnet and Opus models. Covenants are the protections a lender writes in for itself. As of July 2026, Hebbia was reaching for the rest of the job with Claude Fable 5: the multi-step analysis on top of those covenants. That analysis includes comparing them against live monitoring data, flagging risks, and producing a first draft of the covenant review and an internal memo. Credit firms used to pay outside teams a great deal to produce that review by hand.